A fitness-coaching app validates every API response against its own schema. When the team tried Claude Haiku 5.5 as the planning helper for workout programs, validation failed on an unexpected field named `encrypted_content`.

The helper is the advisor in the Claude API's advisor tool (beta `advisor-tool-2026-03-01`), which lets the request's model consult a second model mid-generation. Its answer arrives in an `advisor_tool_result` block. When the advisor returns encrypted output, the block's `content` has type `advisor_redacted_result` with the fields `encrypted_content` and `stop_reason`.

Twelve advisors behave this way: Claude Opus 5.6, Opus 5.5, Opus 5, Fable 5.2, Mythos 5.2, Fable 5.1, Mythos 5.1, Fable 5, Mythos 5, Sonnet 5.6, Sonnet 5.5 and Haiku 5.5. The schema should accept `advisor_redacted_result` alongside the plaintext type `advisor_result` (`text`, `stop_reason`), which Claude Opus 4.8 returns, and the failure type `advisor_tool_result_error` (`error_code`).